# Worked example: packing eight Voyage AI embedding values into one byte

Binary quantization is the most compact output offered by supported Voyage AI embedding models. Quantization means trading high-precision numbers for smaller ones. Compared with 32-bit floats, 1-bit values reduce storage, memory, and costs by 32x, whereas 8-bit integers reduce them by 4x. You request the format with `output_dtype`, whose options are `float`, `int8`, `uint8`, `binary`, and `ubinary`. This example traces the last two.

**Step 1: turn each value into a bit.** Positive values map to 1. Zero and negative values map to 0.

| Value | Bit |
| --- | --- |
| -0.03955078 | 0 |
| 0.006214142 | 1 |
| -0.07446289 | 0 |
| -0.039001465 | 0 |
| 0.0046463013 | 1 |
| 0.00030612946 | 1 |
| -0.08496094 | 0 |
| 0.03994751 | 1 |

**Step 2: pack the bits.** The eight bits form 01001101, read with the leftmost bit as the most significant.

**Step 3: express the byte as an integer.** Under `ubinary`, the sequence is converted directly to a `uint8`: 64 + 8 + 4 + 1 = 77. Under `binary`, it becomes an `int8` through the offset binary method, which here gives 77 - 128 = -51. Both integers describe the same eight bits.

**Step 4: count the output.** Eight dimensions went in and one integer came out. The ratio holds for the whole vector, so a `binary` or `ubinary` embedding is returned as a list of 8-bit integers with one eighth as many entries as the embedding has dimensions. A 2048-dimensional embedding arrives as 256 integers, and a 512-dimensional one as 64.